**Also include the organization’s marketplaces: cleared**

Clearing **Also include the organization’s marketplaces** in a permission policy limits that group to the plugin marketplaces listed in the policy. The checkbox belongs to the policy's **Plugin marketplaces** setting in the Enterprise Admin Console for Claude Desktop 3P. If the policy's list is empty at the moment the checkbox is cleared, the console copies the organization-wide marketplaces into the list. The administrator then removes the marketplaces that the group shouldn't get.